`ToolActivity` is the compact, expandable activity row that the copilot-kit-ag-ui quickstart shows when its Claude Managed Agent uses a built-in tool such as web_search, bash or file operations. The `@ag-ui/claude-managed-agents` adapter emits `TOOL_CALL_*` events for built-in tool use, in addition to the events for the app's visual tools. A wildcard registration of CopilotKit's `useRenderTool` in `web/src/viz/renderers.tsx` renders each of those calls as one of these rows.